**Registration as an early step**

Registration is the Admin API step in which you give Anthropic the details of an Amazon S3 bucket for customer-owned storage, a feature of Enterprise Frontier Safeguards (EFS, in beta). The bucket is allowed to be nothing more than a plan at that point, because you can register first and create it afterward. The Claude Console takes the registered details and uses them to fill in your setup file. That file still has to be obtained from the Console, even when most other steps are scripted through the API.